Native presentation of TLS client certificates made one older setting unnecessary on third-party (3P) Claude Desktop deployments, and versions from 1.49585.0 onward ignore it. Administrators were advised to remove it after all devices reached 1.49585.0 or newer. Two dates were set: users would see an in-app warning beginning November 3, 2026, and acceptance would end November 17, 2026, though deployments setting it went on working as before when the change shipped. The setting was the undocumented client-certificate fallback, deprecated in v1.52386.0 on 2026-09-10.